**My Claude Agent SDK app passes `settingSources: []`, yet on a company-managed laptop it still obeys the policy that IT installed. How do I switch that off in code?**

The `settingSources` option (`setting_sources` in Python) can't do it, because it covers only user, project, and local settings. What you are seeing is endpoint-managed policy, meaning policy placed on the machine itself, such as an MDM plist, a registry policy, or a managed settings file. The Claude Agent SDK loads it from the host whatever value `settingSources` has, including an empty array. The way to disable endpoint policy is to remove the managed settings file, plist, or registry policy from the host.